A team may want to know what is working on its Threads account, or why the account's overall performance has changed. Questions of that kind call for a review of organic analytics on an authorized Threads account. In the Claude marketplace plugin Threads Insights - Automations.app, the skill that carries out this review is named `threads-account-audit`.